**Q: I'm building my first connector for Claude. Halfway through a tool call my server needs the user to pick a project name. Is there a way to ask them directly?**

Yes. The Model Context Protocol (MCP) has a feature for this called elicitation, which lets a remote MCP server ask the person using Claude for input during a tool call. A request takes one of two shapes. A form is built by Claude from a schema that your server sends. A link is a URL that the person opens in their browser. For a project name, a form with a text or choice field fits. Claude's elicitation support applies to MCP specification version 2026-07-28. Signing people in to your own server is a separate topic, handled by connector authentication.